Before upgrading in place to the Claude Team plan, it helps to know where the personal Pro, Max, or Ultra subscription was purchased. A plan bought directly from Anthropic is cancelled automatically, and for a Google Play plan Anthropic asks Google Play to cancel it. Neither description should be assumed for a plan signed up for through the Apple App Store, where in-place upgrades work differently; the Help Center page "Get started with the Team plan" covers that case.